**Design note: the request and stopping rules of a short Claude API agent loop**

This note records how the Python claims agent in the Claude Cookbook notebook "Cost Optimization on the Claude API" (August 9, 2026) is shaped when it tests context management.

**One call holds every setting.** Caching, thinking, effort, the output cap and the beta edits are sibling arguments of a single request. `SONNET` is the notebook's Sonnet model ID, `TOOLS` its tool definitions, and `betas` and `edits` are passed in by the caller so that one function can test different edits.

```python
r = client.beta.messages.create(
    model=SONNET,
    max_tokens=4096,
    system=system,
    tools=TOOLS,
    messages=messages,
    cache_control={"type": "ephemeral"},
    thinking={"type": "adaptive"},
    output_config={"effort": "medium"},
    betas=betas,
    context_management={"edits": edits},
)
```

**History grows by whole responses.** After each call the loop appends `{"role": "assistant", "content": r.content}` to `messages` and selects the blocks for which `b.type == "tool_use"`.

**Three conditions end the loop.** A call to a terminal tool, meaning one that delivers the verdict, ends it. A response with no tool calls ends it. Failing both, it stops after six turns. On any turn that continues, the agent sends a user message with one block per tool call, shaped as `{"type": "tool_result", "tool_use_id": tu.id, "content": ...}`, where `tu` is the `tool_use` block being answered.

**Thinking is retained under the default edit.** The request turns on adaptive thinking, and one of the edits tested is `{"type": "clear_thinking_20251015"}`, sent with the `context-management-2025-06-27` beta. On the Sonnet model used in the notebook, this edit keeps all prior thinking unless configured otherwise. Adding it with default settings leaves the request as it was, so it cannot be counted as a saving in this design.